`OTEL_LOG_ASSISTANT_RESPONSES=1` turns on response logging in Claude Code's OpenTelemetry output. Claude Code 2.1.332 (November 25, 2026) tied two behaviors to it for text sent through SendUserMessage or Cowork's message tool. Unless response logging is on, `tool_input` shows only the length of that text. When it is on, a newly added `assistant_response` event is produced for the text that Claude sends.

```
OTEL_LOG_ASSISTANT_RESPONSES=1
```